**After we turned on thinking titles, our "view reasoning" panel lost its summaries. Did the Claude API break something?**

Nothing broke. Thinking titles, the beta status lines that Claude streams while it reasons, replace the summary in each thinking block. Once a streamed Messages API request sets `thinking.display` to `"titles"` and sends the `thinking-display-titles-2026-12-01` beta, its thinking blocks carry titles where the summary would have been.

A single request returns one or the other, never both. Decide for each request which your screen needs: keep titles where a line such as "Outlining the bulk copy and change capture step." is enough, and ask for the thinking summary on requests that feed the reasoning panel.